**Q: I keep telling Claude Code "always do X after you edit something," and I want a guarantee that it happens. Is there a mechanism that doesn't depend on the model deciding to do it?**

Yes, that is what hooks are for. A hook in Claude Code is a shell command that you define yourself, and Claude Code runs it at a specific point in its lifecycle, such as when it edits a file, finishes a task, or needs your input. The trigger is the lifecycle point itself, so the control is deterministic: the action always happens. You aren't relying on the LLM to choose to run the command. If a step has to run every time, put it in a hook.